**We can't adopt betas this quarter and won't rewrite our keep-tail compactor. What's the responsible way to live with it?**

Accept that the retained turns lose their thinking, and do it deliberately. On the Claude API without the `compact-2026-09-04` beta, `thinking` blocks in turns kept after a client-side window or keep-tail compaction cannot pass the preserved-thinking prefix check, which confirms that earlier history is unchanged. Two approaches have an equivalent effect:

1. Send `drop_block`, one of the `prefix_mismatch_behavior` modes, from the compaction onward.
2. Strip that thinking yourself, as a deterministic strip that you record.

If you strip, never do it in the middle of a tool round. With either approach, measure the impact on your product, decide based on the measurement, and record the decision.